**The structure of Claude Academy's "Introduction to Model Context Protocol" course**

Claude Academy offers a course titled "Introduction to Model Context Protocol", whose lesson titles use the abbreviation MCP for the protocol. The course is organized into four parts, which run in this order: Introduction, Hands-on with MCP servers, Connecting with MCP clients, and Assessment and wrap up.

The first part, Introduction, is short. It holds two lessons, "Introducing MCP" and "MCP clients". A learner therefore meets a lesson named for clients before reaching any of the server material.

Hands-on with MCP servers follows, also with two lessons. The first is "Defining tools with MCP" and the second is "The server inspector".

Connecting with MCP clients is the third part and has the most lessons, five in all. They are "Implementing a client", "Defining resources", "Accessing resources", "Defining prompts" and "Prompts in the client". The two lessons on resources sit next to each other, and the two lessons on prompts come directly after them.

Counting across these first three parts gives nine lessons, two plus two plus five. Tools appear by name in the server part, while resources and prompts appear by name in the client part. After the ninth lesson, the course moves into its fourth part, Assessment and wrap up.